**`BetaManagedAgentsBedrockSessionMultiagentCoordinator`**

`BetaManagedAgentsBedrockSessionMultiagentCoordinator` is the object form of `BetaManagedAgentsBedrockSessionMultiagent`, the resolved multiagent orchestration configuration returned on a `session` in the beta Claude Managed Agents API for Amazon Bedrock. It describes a resolved coordinator topology. Its `type` is `"coordinator"`, and its `agents` array contains the full `agent` definitions the coordinator may spawn as session threads.

```
type: "coordinator"
agents: array of BetaManagedAgentsBedrockSessionRosterEntry
```